An administrator at a manufacturing company on Claude's Enterprise plan is asked to approve a tool that engineers will run on their own laptops with Claude. She hesitates, because software on individual machines has been hard to oversee and harder to withdraw.

The tool is a desktop extension, a local MCP (Model Context Protocol) server packaged with MCPB (MCP Bundles) that runs inside Claude Desktop. Two properties address her concerns. Enterprise organizations get full audit capability for desktop extensions, and administrators can revoke an extension.

She has further controls as well. On Team and Enterprise plans, the organization can upload its own extensions and limit which ones members install, and an organization can turn extensions off altogether. Each extension runs with the permissions of the user, so it can access only what that engineer can access.